**I got JSON-RPC error -32022 back from an MCP server. What is it, and what's inside?**

Code `-32022` is the `UnsupportedProtocolVersionError` of Model Context Protocol (MCP) revision `2026-07-28`. A server sends it when it does not implement the protocol version that your request declared. The error's `data` object has two parts: `supported`, the list of versions the server accepts, and `requested`, the version you asked for. Here a client asked for `1900-01-01`:

```json
{
  "jsonrpc": "2.0",
  "id": 1,
  "error": {
    "code": -32022,
    "message": "Unsupported protocol version",
    "data": {
      "supported": ["2026-07-28", "2025-11-25"],
      "requested": "1900-01-01"
    }
  }
}
```

Compare `supported` with the versions your client implements, then retry with one that both sides share.